`client.beta.sessions.events.stream(session_id)` opens the event stream of a Claude Managed Agents session (beta) in Python, and it is used as a context manager. The client opens the stream first and sends the `user.message` afterward, inside the `with` block. It then iterates over the stream and branches on `event.type`.

```python
with client.beta.sessions.events.stream(session_id) as stream:
    client.beta.sessions.events.send(
        session_id,
        events=[
            {
                "type": "user.message",
                "content": [{"type": "text", "text": "Deploy main to staging."}],
            }
        ],
    )
    for event in stream:
        match event.type:
            case "agent.message":
                ...
            case "session.status_terminated":
                break
```